A due diligence lead receives a corrected revenue figure for one segment and types it into the deal workbook. The total beneath it does not move, because someone had entered that total as a fixed number. He wants workbooks where a correction flows through.

Rule 6 of the datapack-builder skill in Anthropic's Investment Banking plugin targets this problem. It tells Claude to use formulas for all calculations and never to hardcode calculated values, that is, never to type a result in as a fixed number. The rule covers all subtotals, totals, ratios and derived metrics.

The skill gives two reasons: formulas ensure accuracy, and they allow dynamic updates. In a data pack built to this rule, the revenue total is a formula, so it recalculates when he changes the segment figure.